No temporary file is needed when a Go program builds JSON at run time and wants to upload it to the Claude API. The Anthropic Go SDK types its upload parameters as `io.Reader`, so a reader over a string works just as an opened file does. Wrap the string with `strings.NewReader`, give it a name and type with `anthropic.File()`, send it with `client.Files.Upload()`, and read the new file's identifier from `fileMetadata.ID`:

```go
contents := `{"status": "ready"}`
fileMetadata, err := client.Files.Upload(context.TODO(), anthropic.FileUploadParams{
	File: anthropic.File(strings.NewReader(contents), "status.json", "application/json"),
})
if err != nil {
	panic(err)
}
fmt.Println(fileMetadata.ID)
```